**Who a skill is written for**

The reader of a skill is another instance of Claude, and that determines what goes in it. Useful content is whatever would benefit Claude without being obvious to it: procedural knowledge, details specific to the domain, or assets that can be reused. This holds whether the skill was just generated or already existed. Anthropic's skill-creator skill, in the `anthropics/financial-services` repository on GitHub, states this at the opening of its editing stage, Step 4.